At a veterinary clinic, the practice coordinator has a phone agent that chats politely but cannot book an appointment or hand an urgent caller to a staff member. He needs it to take real actions in the middle of a conversation.

Vapi voice agents do this through tools that they use during calls, and the Vapi MCP connector for Claude lets Claude create and edit those tools. The listing in the Claude marketplace gives booking, lookups and call transfers as examples, which matches both of his gaps. The connector's tools for this work include `create_tool` and `get_tool`. He describes the booking action and the transfer he wants, and Claude builds or edits the corresponding Vapi tools in his Vapi account.